Keeping points, elite status and benefits, and exclusive member offers is one stated reason to reserve a room on a hotel's own official website, and getting the direct rate is another. Both claims come from DirectBooker, describing its plugin for Claude. When a traveler using the DirectBooker plugin is ready to book, the booking is made directly with the hotel on that official site.